**Q: I'm sketching the architecture for Claude apps gateway before a design review. What connects to it, and what does it connect to?**

On the client side, Claude Code clients and Claude Desktop reach the gateway over HTTPS, authenticating with bearer tokens. The gateway itself is self-hosted inside your infrastructure and has four outward relationships. It signs users in against your identity provider (IdP). It keeps authentication state in PostgreSQL. It relays telemetry to your OpenTelemetry Protocol (OTLP) collector. Finally, it forwards inference to the upstream provider, which can be Amazon Bedrock, Claude Platform on AWS, Google Cloud, Microsoft Foundry, or the Anthropic API.